**What 16, 64 and 250,000 mean for project tags**

Sixteen is the most tags a project may carry once a Claude Admin API request finishes, so a project holding 16 tags, two of them under archived tag keys, is already full. The number 64 appears twice in this beta feature: it caps the active tag keys in an organization, and it caps the tag keys in a single request to set tags, with removals counted. The figure 250,000 is the ceiling on active values on one tag key's list.